A landing-page generator produces HTML, and its reviewers want to see each result rendered next to its grade. The developer's workaround drops the model's HTML directly into the review page, where its styles leak into the table and its scripts run.

For a custom page in a Claude hillclimb or eval, built beyond the standard `report.html`, model-written HTML is shown in only one way: inside an `<iframe>` whose `sandbox` attribute has no `allow-` flags. The HTML goes in the iframe's `srcdoc` attribute and is escaped like any other attribute value, using the page's single escape function.

```html
<iframe sandbox srcdoc="&lt;h1&gt;Spring sale&lt;/h1&gt;"></iframe>
```

The bare `sandbox` attribute is deliberate, and no flag beginning with `allow-` is added to it. The reason is that anything read from disk, model output included, is data and must stay inert on the review page.